Go-to-market (GTM) work such as researching accounts and contacts, preparing for calls and following up on them, writing personalized outreach, and prospecting is packaged for Claude in one partner-built plugin. The same package covers watchlists for accounts and champions, contact actions, reports for managers, ROI attribution and weekly briefings. It is the Common Room plugin, found in the `partner-built/common-room` folder of Anthropic's GitHub repository `knowledge-work-plugins`.